A list of refused workspaces in your inbox shouldn't be read as the full set of affected workspaces on Claude Platform. Anthropic includes workspaces that your key management service turned away recently, and others might be missing. This list appears in the failure email that usually goes to organization members who can manage encryption keys when a customer-managed encryption key fails. Those members usually get an email on recovery too, in addition to the `external_key` events from organization webhooks (beta).